**Q: A colleague swears she never switched off a Claude skill, yet it's off for her now. Can we check whether the system did it?**

Look for a `claude_skill_auto_disabled` activity (the `ClaudeSkillAutoDisabled` object) in the Claude Compliance API feed. It is recorded when a skill that was automatically turned on for a member is later turned off for that member automatically, rather than by the member's own action.

```
GET /v1/compliance/activities?activity_types[]=claude_skill_auto_disabled
```

Three fields are required on each record: `user_id`, the member who had the skill turned off; `reason`, which explains why; and `actor`. Match `user_id` against your colleague's ID. Keep the scope in mind: this activity concerns skills that had been switched on automatically in the first place.